Triaging production alerts, maintaining internal tools and answering questions about payer rules were the jobs that healthcare organizations were giving to Claude Tag (beta), Anthropic's way of adding Claude to Slack as a teammate, in September 2026. Insight Health, Tennr and Medallion were each building human-agent teams with it. Anthropic told their stories on September 14, 2026, in an article titled "How healthcare organizations use Claude Tag."